**Replacing the OAuth client secret that Anthropic holds for a connector**

When the OAuth client ID or secret for a connector in the Claude directory needs to change, or users should sign in a different way, the author makes the update in the developer portal dashboard. The steps are to open the listing's submission detail page and click Edit authentication or Author authentication, depending on which label appears. That control sits under Connection & authentication.